The Chatbase MCP server, the official connector between Claude and the Chatbase customer support platform, gives Claude a set of help desk ticketing abilities. Claude can search support tickets, read them, create new ones and update existing ones. It can also reply to customers, add internal notes to tickets, and check teams and statuses. All of this happens inside the user's Chatbase workspace.